A crossword construction tool on Claude Sonnet 4.6 (`claude-sonnet-4-6`) gives the model a number of tokens for reasoning. The developer compares that number with the short reasoning summary in each response and can't make the two match.

The tool uses manual extended thinking, the Claude API's legacy thinking mechanism, set with these Messages API fields:

```json
{
  "model": "claude-sonnet-4-6",
  "max_tokens": 16000,
  "thinking": {"type": "enabled", "budget_tokens": 10000}
}
```

The `budget_tokens` value applies to the full thinking, not to the summary that the response returns, so the summary is the wrong thing to measure. The value is also a target for how many tokens Claude uses for thinking, not a strict cap.

One sizing rule applies: `budget_tokens` must be less than `max_tokens`, which leaves room for the response, unless the request uses interleaved thinking. A budget of 10000 under a limit of 16000 satisfies it.